An administrator at a consumer goods company wants only the marketing department to make animated explainers with Claude. He gave that group the right switch in their role, but marketers still can't start one.

On Claude Enterprise plans, custom roles let an admin turn an artifacts feature on for specific groups instead of the whole organization. The organization setting is the main switch, and custom roles are the per-user switches underneath it. If a feature is off at the organization level, no custom role can grant access to it.

Animated explainers come from the Motion template (beta), which is off by default on Enterprise plans. The administrator first goes to Organization settings > Artifacts and turns on Motion under Templates. With that main switch on, the Motion capability in the marketing group's custom role takes effect, and he leaves it off in the other custom roles.